A user's role, recorded under `## Who's using this` in the plugin's CLAUDE.md config, determines which work-product header tops an NDA triage report. The header text itself is kept under `## Outputs` in that file, and Claude prepends it no matter which result the agreement receives: GREEN (route to signature), YELLOW (lawyer review of specific items) or RED (stop, talk to legal). The requirement applies to all three output templates of nda-review, a skill in the commercial-legal plugin of Anthropic's claude-for-legal GitHub repository.